Below-level writers need different structural support depending on what they are writing. An explanatory or informational piece starts from a web organizer and moves to a paragraph frame. A narrative relies on either a story spine or a structured story map, and an opinion or argumentative piece uses a claim–reason–evidence frame. These three pairings come from the "Literacy task → primary scaffold" table in `references/ela.md`, part of Anthropic's `k12-lesson-differentiation` skill.